# Troubleshooting the timing helpers in the Claude latency cookbook

These entries cover the Python helpers in the Claude Cookbook "Latency Optimization on the Claude API" (`anthropic` 2.2.0 or later). `timed_stream()` sends one streamed Claude API request, with an optional deadline, and returns the message plus timing marks.

**A 400 error surfaced immediately.** This is intended. Statuses 400 through 428 mean the API rejected the request, and these are never retried. A 429 or higher, or a connection error, earns another try after 10 seconds, up to three attempts in total.

```python
retry = (anthropic.APIStatusError, anthropic.APIConnectionError, httpx2.TransportError)
if not isinstance(e, retry):
    raise
if not tries_left or 400 <= getattr(e, "status_code", 500) < 429:
    raise
if deadline is not None and time.perf_counter() + 10 >= deadline:
    raise TimeoutError from None
time.sleep(10)
```

**A 429 became `TimeoutError` with no retry.** The request had a deadline too close for the 10-second pause to fit. With a deadline set, an `anthropic.APITimeoutError`, an `httpx2.TimeoutException` or an already passed deadline also ends in `TimeoutError` without a retry.

**"First answer text" equals "done".** The reply contained no answer text, so the end-of-reply time was substituted: `marks.get("text", marks["done"])`. "Done" is time to last token (TTLT), the seconds until the reply finished.

**"First thing on screen" is smaller than "first answer text".** Thinking text arrived ahead of the answer. The first figure takes whichever kind came first, and the second counts answer text only.

**The thinking column shows 0.** Thinking tokens, a share of the output tokens, come from `usage.output_tokens_details.thinking_tokens`. A missing details object is logged as zero:

```python
details = getattr(usage, "output_tokens_details", None)
thinking_tokens = details.thinking_tokens if details else 0
```